A developer writing a small HTTP wrapper by hand wants to ask which GitHub repositories a Claude Tag Bundle grants Claude, and he is unsure what to send besides his credentials. The Claude API's beta Get Bundle Repositories endpoint (`GET /v1/organizations/claude_tag/bundles/{bundle_id}/repositories`) lists two headers, both marked optional. `anthropic-version` takes a string. `anthropic-beta` takes an array of AnthropicBeta values.

Anthropic's example request for this endpoint sets both of them, with these values:

```
anthropic-version: 2026-10-21
anthropic-beta: experimental-claude-tag-2026-10-21
```

Putting those two lines into his wrapper, next to the `Authorization: Bearer $ANTHROPIC_API_KEY` header that carries the API key, reproduces the headers of the example call exactly.